Some turns in a Python Agent SDK session are injected, such as task notifications and peer messages. An application that wants to know where one of these came from can check the provenance value attached to the `UserMessage`, provided it runs SDK version 0.2.137 or newer. A result of `None` means the Claude Code CLI gave the message no attribution. That value lives in the `origin` field, typed `MessageOrigin | None`.

```python
if isinstance(message, UserMessage) and message.origin is not None:
    print(message.origin)
```